Order within `tags` carries meaning on a `results.jsonl` row in the `/claude-api build-eval` workflow. The first entry, `tags[0]`, is the primary grouping key and becomes the section header in the eval table, so it should be the cut that the user cares about most: topic, task type or difficulty bucket. Later entries render as chips, small labels beside the prompt, in both the eval view and the transcript view. In this example, `billing` is the header and the others are chips.

```json
{"tags": ["billing", "hard", "spanish"]}
```